A meeting's ID, topic, host and start time all appear in the sample `meeting.started` webhook event given by the webhooks reference of the partner-built Zoom plugin for Claude (anthropics/knowledge-work-plugins). They sit in the fields `id`, `topic`, `host_id` and `start_time` of `object`:

```json
"object": {
  "id": "meeting_id",
  "topic": "Meeting Topic",
  "host_id": "host_user_id",
  "start_time": "2024-01-15T10:00:00Z"
}
```

That `object` sits beside `account_id`, and both are inside the event's `payload`.